**Checking my understanding: in the tax-season-organizer skill, a one-owner LLC goes on Schedule C and a multi-owner LLC goes through a K-1?**

That matches the skill's table of business types in Anthropic's Small Business plugin. A single-member LLC is grouped with sole proprietors: income is reported on Schedule C, flows into the owner's personal 1040, and self-employment (SE) tax applies. A multi-member LLC is grouped with partnerships: income is reported through Schedule K-1 into the personal 1040, and SE tax applies on earned income. Both kinds of business therefore end up on the personal 1040, and the difference lies in the schedule used and in the "earned income" qualifier for the partnership group.